**What contains a long tool-calling turn on Managed Agents 0.20.0?**

No reply count does. On self-hosted Claude Managed Agents 0.20.0, an agent that keeps calling sandbox tools or custom tools within one turn continues past 500 model replies and can go on indefinitely. When no person is present to notice, spending can keep growing, so each unattended session should be given a session budget. Enter the amount in cents rather than dollars, since a value of "500" allows $5 and not $500.